**Q: `claude-opus-5-6` answered "C" and the thinking block came back blank, yet usage shows 31 output tokens. Blank means it didn't think, so why the count?**

A blank field doesn't mean that thinking was skipped. In a Messages API response, the `thinking` field of a `thinking` block is empty when the request doesn't ask for a summary of the thinking. The relevant parts look like this:

```json
{
  "content": [
    {"type": "thinking", "thinking": "", "signature": "EosnCkYICxIMMb3LzNrMu..."},
    {"type": "text", "text": "C"}
  ],
  "usage": {"input_tokens": 95, "output_tokens": 31}
}
```

Thinking is billed as output whether or not you see a summary, and that is how a one-letter reply reaches 31 output tokens in this example. To use fewer tokens, set a lower effort level on the request.